The Ladder field, which traces escalation in the paging-log template of Anthropic's On-Call Kit (anthropics/oncall-kit), gives partial states their own lines. The template lists three of them. One is the ack-then-silence nudge. Another is re-fire-after-ack, a re-fire following acknowledgement, which is treated as a new decision and gets a new entry. The third is page-unconfirmed, where an unconfirmed page goes to the fallback path.